**My colleague says that as long as the version we return to has grants, our whole `agent_identity.wag` block is safe to carry back. True for self-hosted Claude Managed Agents?**

Not entirely. `agent_identity.wag` is the server setting for workload authorization grants (beta), and a release can have grants while lacking the `client_id` option under that setting. A release that lacks `client_id` there can't start if `client_id` is set. So a rollback calls for two checks. First, does the older release have grants at all? Release 0.17 and earlier don't, and they can't start with `agent_identity.wag` set. Second, does it have `client_id` under `agent_identity.wag`? If not, leave `client_id` unset before starting it.